**Worked example: three research requests to Claude with ToolUniverse**

A researcher has installed the ToolUniverse desktop extension in the Claude Desktop App, which connects Claude to scientific databases and models. She sends three requests.

The first concerns therapeutic discovery:

```
Identify targets for hypercholesterolemia, prioritize one using evidence from OpenTargets and literature, then screen known drugs and close analogs, and rank candidates by predicted binding and ADMET tradeoffs. Provide intermediate evidence and a final shortlist.
```

ADMET stands for absorption, distribution, metabolism, excretion and toxicity. This target-to-candidate workflow queries disease-target associations with the OpenTargets API, retrieves protein structures from RCSB PDB, analyzes molecular interactions with ChEMBL compound data, predicts binding affinities with integrated ML models and generates research hypotheses.

Her second request starts from genome-wide association studies (GWAS):

```
From GWAS hits for type 2 diabetes, map variants to candidate genes, summarize functional annotations and tissue expression, and return enriched pathways with supporting references and links to primary sources.
```

Here the path runs from variant to gene to pathway. The GWAS Catalog supplies disease-associated variants, Ensembl and NCBI databases map SNPs (single-nucleotide variants) to genes, Gene Ontology provides functional annotations, GTEx covers tissue-specific expression, and KEGG and Reactome identify pathways.

The third is a literature synthesis:

```
Search PubMed and Europe PMC for recent CRISPR off-target detection methods, extract key experimental settings and reported failure modes, and produce a structured comparison table with citations.
```

Workflows of this kind search PubMed, Europe PMC and bioRxiv, summarize papers and extract key findings, analyze citation networks with Semantic Scholar, identify trends through temporal analysis and cross-reference ClinicalTrials.gov data.